Sometimes a Claude Enterprise admin has a single question about spend and no need for a report, for instance which member spent the most this month and on which model. A question like that can be asked in everyday words, and the surface built for such ad-hoc, plain-language questions is Analytics chat.